Priyanka develops software for a veterinary clinic. An online converter has just turned her sample data into a neat structure showing that `ids` is an array of numbers and `primary_id` is a string. She is tempted to stop, yet nothing in the output says what those two inputs mean or how they differ.

For a tool used by Claude on Amazon Bedrock, the most important step in creating the JSON schema (the specification of the function's arguments) is adding a detailed `description` key to each property. These descriptions help Claude understand exactly what each argument does and how to use it. Priyanka adds a `description` to `ids` and another to `primary_id`, for example:

```json
"description": "The ID of the main patient record to update."
```

She does the same for every remaining property and makes each description very detailed.